A genealogy research assistant built on Claude Fable 5.1 chats with hobbyists across hundreds of turns. Its backend shrinks the history by sending "summarize this chat" and keeping the reply, and users complain that ancestors they already ruled out come back as candidates.

Replacing a long history with a summary is called compaction, and here it happens on the client side, in the app's own code. Claude Fable 5.1 responds well when it is told explicitly what the summary must retain, so the one-line request should become a prompt that names what to keep: problems and their resolutions, approaches tried or set aside, decisions and constraints, the current state, open items, and exact details such as names and dates.

Server-side compaction on the Claude API already gives the model this direction. The explicit instruction is needed when the developer's own code requests the summary.